The `strategic-brief` slash command in Anthropic's claude-cookbooks chief of staff agent, a Claude Agent SDK example, tells Claude to coordinate with two subagents. The `financial-analyst` subagent is assigned to the brief's Financial Analysis section, and the `recruiter` subagent is assigned to its Talent Perspective section. The prompt names both in one instruction:

```markdown
Coordinate with both the financial-analyst and recruiter subagents to provide:
```